`manage-boards` is the component of the MakeBox for Pinterest plugin for Claude that reviews and organizes what a user already has on Pinterest: boards, sections and existing Pins. Its actions are to list, create, rename, edit Pin text, move or delete. One condition applies throughout, according to the plugin's listing: changes are always made with the user's approval.